**Q: My ingestion service does some processing before it replies, about 7 seconds. That's under the 10-second timeout for Claude API span deliveries, so I'm fine, right?**

No, because the 10 seconds is only the overall cap. For each OpenTelemetry delivery request from the Claude API, your endpoint has two tighter deadlines: it must finish the TLS handshake within 5 seconds, and it must send the response headers within 5 seconds. A service that waits 7 seconds before sending headers misses the second one.

The 10-second figure is the total for one delivery, and it includes any resend, such as the uncompressed resend that follows a rejected gzip request. After a timeout the API retries later, but only a limited number of times, so get the response headers out within 5 seconds.